Priya runs platform engineering at a retailer where the company's own server already approves or rejects every prompt employees send to Claude. She notices a gap in what she wants: Claude also calls tools while it works, and she would like her server to see those calls before they execute.

That prompt screening is inference hooks, a generally available feature of Claude Enterprise plans, and it has a setting for this case. With "Validate tool calls" turned on, Claude sends tool calls to the same organization-hosted server before they run, in addition to the prompts it already sends. Inference hooks are managed by Owners and Primary Owners, so Priya either switches on "Validate tool calls" herself if she holds one of those roles or asks someone who does.